An organization with Access Transparency enabled on Claude Platform may want evidence that its recorded events have not been deleted or edited since Anthropic committed them. Signed checkpoints (statements that commit to all entries up to that point) and Merkle proofs, both fetched from the Compliance API, supply that evidence. The beta feature that provides them is the organization's transparency log.